Some of the pages that Elif's recipe organizer reads are enormous, with long comment threads under a short recipe. Her app uses the Claude Messages API to fetch them, and she wants to bound how much page text enters the model's context.

The optional `max_content_tokens` field on the `web_fetch_20250910` tool does this. It sets the maximum number of tokens used by including web page text content in the context, and its minimum value is 1.

```json
{
  "type": "web_fetch_20250910",
  "name": "web_fetch",
  "max_content_tokens": 5000
}
```

Two limits of the setting affect her design. The limit is approximate, so Elif should not treat 5000 as an exact count. It also does not apply to binary content such as PDFs, so a cookbook sample published as a PDF is not bounded by this field.